Kwame administers Windows laptops for an insurance company through Intune. He would like to run a script on each machine that drops Claude Code's company policy file into the right folder, and he needs to know which folder that is.

The template `windows/Set-ClaudeCodePolicy.ps1`, found in the `examples/mdm` directory of the anthropics/claude-code repository, does this job. It is used with Intune **Platform scripts**, and it writes `managed-settings.json` to:

```
C:\Program Files\ClaudeCode\
```

The settings it writes start as the minimal example `permissions.disableBypassPermissionsMode`, which Kwame changes to suit his company. Because the script is a community-maintained template that may be unsupported or incorrect, he is responsible for its correctness and runs it on one laptop before the rest of the fleet. Settings delivered like this cannot be overridden by users.